**Base URL and authentication for Claude Tag Bundle credential calls**

*What URL do I hit for Bundle credentials, and with what key?*

Every credential endpoint in the Claude Tag API (beta, Claude Enterprise organizations only) sits under the Bundle that owns the credentials:

```
https://api.anthropic.com/v1/organizations/claude_tag/bundles/{bundle_id}
```

Substitute your Bundle's ID for `{bundle_id}`, then append the credential path. To list a Bundle's credentials, for example, send a `GET` to that URL with `/credentials` on the end.

Two things have to accompany each request. The first is an Enterprise Admin API key, which is the key type these endpoints call for. The second is the set of Claude Tag API headers. The beta header value for this API is `experimental-claude-tag-2026-10-21`.